**Two teams, one allowance**

At a farm-equipment manufacturer, the service team built a repair-manual assistant and the sales team built a quote drafter. Both planning documents assume a full 300 new jobs per minute, and neither team has compared notes with the other.

Both tools call Claude Managed Agents (beta) under the same organization, and the organization is the scope of its endpoint rate limits. The create limit, covering endpoints such as those for agents, sessions, and environments, is 300 requests per minute for each organization. The read limit, covering retrieve, list, stream, and similar endpoints, is 1,200 requests per minute for each organization.

The teams therefore need to divide the numbers between them, for example 200 creates and 800 reads per minute for service, and 100 creates and 400 reads for sales. The organization's spend limits and usage-tier rate limits apply as well.